**List Organization Rate Limits on Claude Platform on AWS**

On Claude Platform on AWS, List Organization Rate Limits is served from the regional host `aws-external-anthropic.$AWS_REGION.api.aws`. The curl request is signed with SigV4 through `--aws-sigv4`, takes the AWS access key pair in `--user`, and adds two headers: `x-amz-security-token` for the session token and `anthropic-workspace-id` for the workspace.

```bash
curl https://aws-external-anthropic.$AWS_REGION.api.aws/v1/organizations/rate_limits \
    -H 'anthropic-version: 2026-10-21' \
    --aws-sigv4 "aws:amz:$AWS_REGION:aws-external-anthropic" \
    --user "$AWS_ACCESS_KEY_ID:$AWS_SECRET_ACCESS_KEY" \
    -H "x-amz-security-token: $AWS_SESSION_TOKEN" \
    -H "anthropic-workspace-id: $ANTHROPIC_AWS_WORKSPACE_ID"
```